**Q: What was actually slowing Base44's engineers down before they had Claude Fable 5?**

Small and medium-scope features shipped quickly at Base44, the vibe-coding platform. The slow part, according to Anthropic's July 2026 customer story, was any change to the platform's core that touched multiple interdependent parts. Before Claude Fable 5, that work had to wait for Base44's top three engineers or a specialist to free up.

Two bottlenecks were named. One was the native mobile infrastructure, which only engineers with mobile expertise could change. The other was Base44's system prompt, which has hundreds of permutations. Those vary by whether someone is on their first app or their fifth, whether they are a free user or a subscriber, and by the category and features of the app being built.